A graduate student's Python script sends survey answers to the Claude API for coding into themes. When it stops overnight, the log says only "failed", so she cannot tell a mistyped model name from throttling or lost Wi-Fi.

The Anthropic Python SDK separates these with typed exceptions. Wrapping the call in `try` and adding four clauses covers them:

```python
try:
    msg = client.messages.create(...)
except anthropic.NotFoundError as e:
    ...
except anthropic.RateLimitError as e:
    ...
except anthropic.APIStatusError as e:
    print(e.status_code, e.message)
except anthropic.APIConnectionError as e:
    ...
```

`NotFoundError` is a 404, such as a bad model ID. `RateLimitError` is a 429, where the script backs off and retries, unless the cause is a monthly spend cap. `APIStatusError` takes any other non-2xx HTTP response and exposes `e.status_code` and `e.message` for the log. `APIConnectionError` means the network failed before a response came back.